# Catching invalid Claude Tag domain entries before they are sent

Several mistakes in a domain entry, the rule in a Claude Tag Bundle that allows or blocks requests to hosts, produce a `400` response with no error code. A local check can name the problem more precisely. The Claude Tag API is in beta and is open to Claude Enterprise organizations only.

Three rules can be tested from the request body:

1. **List length.** Every list inside `match` needs from 1 to 100 items, so an empty list fails just as a list of 101 does.
2. **Pattern size.** Each item in `path_patterns` must be 1 to 1,024 bytes. The unit is bytes, so encode the pattern before you measure it.
3. **Action switches.** An update that moves an entry between allow and block must carry `ports`, `methods`, and `path_patterns` along with the new `action`.

This plain Python helper applies them:

```python
def find_problems(match, switching_action):
    problems = []
    for name, value in match.items():
        if isinstance(value, list) and not 1 <= len(value) <= 100:
            problems.append(f"{name}: needs 1-100 items")
    for pattern in match.get("path_patterns") or []:
        if not 1 <= len(pattern.encode()) <= 1024:
            problems.append("path pattern: needs 1-1,024 bytes")
    if switching_action:
        for name in ("ports", "methods", "path_patterns"):
            if name not in match:
                problems.append(f"{name}: send it with the new action")
    return problems
```

A fourth rule depends on the Bundle and not on the body. A Bundle stops accepting additions at 500 domain entries, counting the ones that people added. That failure does carry a code: the add request returns `400` with `domain_limit_exceeded`. To see how close a Bundle is, count its entries through the paginated `GET /domains` endpoint under `https://api.anthropic.com/v1/organizations/claude_tag/bundles/{bundle_id}`.